Priya, a site reliability engineer, had Claude Code build a web page charting last week's failed deploys, and her manager bookmarked the link. Now the manager wants a regional view, and Priya worries that a revised page means sending out a new address.

The page is a Claude Code artifact, a live web page published from a session to claude.ai and available on Pro, Max, Ultra, Team, and Enterprise plans. Priya changes it by asking Claude for the revision in plain language:

```text
Add a per-region breakdown below the summary chart and republish.
```

Claude publishes the revised page to the same URL, so the address her manager saved stays the same. If Priya gives Claude a long-running investigation instead, she can let that task republish the artifact as it makes progress, again at the one URL.